A Zoom app that adds, fetches, lists and removes webinar registrants touches four endpoints with four different OAuth scopes. The Zoom plugin's granular-scopes reference, in Anthropic's knowledge-work-plugins repository, pairs them this way, and gives `:admin` and `:master` forms of every scope too:

```
Add a webinar registrant      webinar:write:registrant
Get a webinar registrant      webinar:read:registrant
List webinar registrants      webinar:read:list_registrants
Delete a webinar registrant   webinar:delete:registrant
```

Reading one registrant and listing registrants are scoped separately, with the list call using `webinar:read:list_registrants`.